A beekeeping cooperative's app records hive weights in `data.csv`. Its developer wants an agent to spot weak colonies and has been hosting the file on a temporary web server for the agent to fetch.

Claude Managed Agents (beta, header `managed-agents-2026-04-01`) accepts files directly, in two steps. The developer first uploads the file with the Files API. The returned `file.id` then goes into a session resource as `file_id`, which mounts the file in the sandbox where the agent reads and processes it. With the Python SDK:

```python
file = client.files.upload(file=Path("data.csv"))

session = client.beta.sessions.create(
    agent=agent.id,
    environment_id=environment.id,
    resources=[
        {"type": "file", "file_id": file.id, "mount_path": "/data.csv"},
    ],
)
```

Uploading only stores the file; the resource entry is what places it in front of the agent. Amazon Bedrock works differently: sessions there get files without the Files API.